**Validity Engage in the Claude marketplace: an overview**

Validity Engage is a plugin listed in the Claude marketplace. It connects Claude to the Validity Engage product, from which it takes its name, and retrieves three categories of data:

1. Inbox placement
2. Deliverability
3. Competitor Intelligence & Inspiration

The connection works in one direction. Because the plugin is read-only, Claude can retrieve data from Validity Engage through it but cannot use it to write changes back. One capability is explicitly outside its present scope: the plugin does not currently support Pre-send QA.

The data comes from Validity itself. The plugin pulls it directly from Validity's APIs and then surfaces it in Claude, so Validity is the origin of the data and Claude is the place where the user sees it.

Five tools make up the plugin, each identified by an exact name:

- `ask_ValidityEngage`
- `engage_suggestions`
- `get_user_profile`
- `get_weekly_trends`
- `show_email_preview`

Two of the names begin with `get_`, namely `get_user_profile` and `get_weekly_trends`. Only `ask_ValidityEngage` contains capital letters; the other four are written entirely in lowercase with underscores. All five belong to a plugin whose access is limited to reading.